Running `/claude-api build-eval` from the `claude-api` skill ends with an eval that the user can execute: input examples, a way to run their Claude app on them, and grading for the outputs. The result has to earn the user's trust and be good enough that deploy decisions could rest on it. A document that discusses evals does not meet the command's goal.